**The Canopy data model**

Canopy is a JIRA-like project management application specified in `prompts/canopy/BUILD_PLAN.md`, a file in Anthropic's GitHub repository anthropics/riv2025-long-horizon-coding-agent-demo. That repository was built for the AWS re:Invent 2025 demo and is now archived and unmaintained. Alongside projects, the build plan describes ten core data entities: issues, sprints, boards, users, labels, components, comments, an activity log, saved filters and custom fields.

Four of these ten entities point to Zod schemas, which the plan treats as the single source of truth for request and response types. They sit in `shared/src/schemas/`, one file each: `issue.ts`, `sprint.ts`, `board.ts` and `comment.ts`. The enumerations they share are collected in `common.ts`, namely `IssueType`, `Priority`, `SprintStatus` and `StatusCategory`.

The issue is the most detailed entity. Its type must be Story, Bug, Task, Epic or Sub-task, and its priority runs through five levels: Highest, High, Medium, Low and Lowest. Every issue receives a generated key such as "CAN-123" and needs a summary, which serves as its title and may not exceed 255 characters. Its status is a string that references a board column. Estimation is optional, and story points, when given, fall between 0.5 and 100.

Those points feed the sprint entity. A sprint is future, active or completed, the three values of `SprintStatus`. It may carry a goal, a start date and an end date, though none of the three is required. Its `velocity` field is calculated, and it equals the story points completed.